**Q: Our team switches between models in Claude Code. Can I see how many tokens each model used?**

Yes. Each record from the Claude API's beta Claude Code Usage Report endpoint, `GET /v1/organizations/usage_report/claude_code`, includes a `model_breakdown` array that splits token usage and cost by AI model. One entry looks like this:

```json
{
  "estimated_cost": {
    "amount": 186,
    "currency": "USD"
  },
  "model": "claude-opus-5-5",
  "tokens": {
    "cache_creation": 2340,
    "cache_read": 8790,
    "input": 45230,
    "output": 12450
  }
}
```

`model` names the model used. The `tokens` object holds four counts: `input` tokens consumed, `output` tokens generated, and `cache_creation` and `cache_read` tokens consumed. The `estimated_cost` object gives that model's estimated cost, with `amount` in minor currency units such as cents. A record covering both `claude-opus-5-5` and `claude-sonnet-5-5` has an entry for each.